A developer building a coding agent has a `run_tests` tool that takes 4 minutes. Her prototype answers the call immediately with "started" and offers a home-made status tool, which the agent calls over and over because it has nothing better to do.

Async tools on the Messages API cover this case, with no beta header of their own, on Claude Opus 4.8 and newer models. The application answers the slow call with a `tool_result` whose `status` is `"running"` and sends the outcome later. The feature's wait tool gives Claude a way to pause when it has nothing else to do or say until that outcome arrives. Lacking it, Claude could only keep checking on the work or finish its turn with nothing to say.

She adds this entry to `tools`, then leaves each `wait` call unanswered until the tests finish:

```json
{ "type": "wait_20261101", "name": "wait", "max_wait_seconds": 600 }
```